**Q: When I move from the PD-L1 sample to my own protein, do my target files get added to the life-sciences repo?**

They do not. The sample README of the binder-gauntlet skill, which designs and checks de novo miniprotein binders, states: "Your own target files are never checked in to this repository." The repository in question is anthropics/life-sciences on GitHub. The public PD-L1 sample files are handled in a similar way. They are not redistributed but fetched by you from the Protein Data Bank and UniProt, and the README says to run `fetch-sample.sh` from an empty working folder outside the repository so that the fetched files never end up in a commit.